**Q: My Claude Managed Agents job runs overnight from Ruby with nobody around. Can I just approve every paused tool call so it finishes?**

Don't. For an unattended run, reply `"deny"` to paused calls, and never reply `"allow"` to all of them. The decision logic is yours to write: a function such as `approve(event)` can ask a person or apply your own rule. It isn't an SDK method. With `event` as a tool-use event from the session stream:

```ruby
def approve(event)
  false # unattended run: deny
end

if event.evaluated_permission == :ask
  client.beta.sessions.events.send_(
    session.id,
    events: [{
      type: "user.tool_confirmation",
      tool_use_id: event.id,
      result: approve(event) ? "allow" : "deny"
    }]
  )
end
```

An `evaluated_permission` of `:ask` marks a call that is waiting for your decision.